`allowed_hosts` appears at two layers in Claude Managed Agents, and an environment-variable vault credential depends on both.

- On the credential, `networking.allowed_hosts` controls which requests use the secret. It does not control which requests are allowed.
- On the environment, the agent has to be able to reach the domain: networking is either `unrestricted`, or the host is listed in the environment's own `allowed_hosts`.

The secret-substituted request fails if the domain is missing from either layer.